Will replaying a tool-using conversation trigger its tools again? Not during Claude Code's preserved thinking check, because every replay has `tool_choice` set to `none` and requests just a few output tokens. The replays and test requests still appear on your bill at the model's normal rates, as they are ordinary Messages API calls. You see the cost and give approval before anything goes out. These safeguards belong to the `claude-api` skill's `preserved-thinking-migration` subcommand, which looks for history edits that invalidate `thinking` blocks.